`claudeCode.usePythonEnvironment` is the setting that configures automatic Python virtual environment activation for Claude Code in VS Code. Anthropic added the automatic activation in version 2.1.21 of its agentic coding tool. Its purpose is to ensure that `python` and `pip` commands use the correct interpreter.